Solvely's learning companion, powered by Claude, does more than homework support and visualizations. Anthropic's case study of Solvely.ai lists three further areas. It generates study guides, flashcards, and quizzes that gamify learning and give immediate feedback. It assists with research, paper formatting, and proper citations. It also offers personalized test preparation that adapts to each student's learning style and knowledge gaps.